Six months into her rotation, a new graduate student has optimized protocols and tidied up her reagents. The one experiment that could show the whole idea is wrong remains unscheduled, and she asks what to do next.

The risk assessment skill in Anthropic's Bio-Research plugin states a key principle for go/no-go experiments, the tests whose results decide whether a project continues: "Cut right to the critical go/no-go experiment. Don't just start with easy stuff—the risk points aren't going away."

Easy work leaves the dangerous assumptions as unresolved as before. The skill flags starting with low-risk work while avoiding the high-risk tests as the "Ostrich Pattern", one of its red flags. Following the principle, she would pick her highest-risk assumption, design the most direct test possible even if it is crude, define which results mean go, pivot or stop, and run it at the earliest feasible moment.